Pinning Terraform to one profile, whatever the shell happens to export, takes a single argument in the provider block. Without it, the beta `anthropics/anthropic` provider lets an exported `ANTHROPIC_API_KEY` or `ANTHROPIC_AUTH_TOKEN` silently override any profile on the Claude API, so a run can use a credential that its author didn't intend. The argument is `profile`:

```hcl
provider "anthropic" {
  organization_id = var.organization_id
  profile         = "default"
}
```